A weather analytics startup wants Claude to write a script that loops over fifty stations and calls the app's own sensor lookup tool from inside that script. This is programmatic tool calling: code that Claude runs in the code execution tool calls the request's other tools. The developer checked `server_tools.code_execution.supported` in the Claude Models API, but that field reports only whether the model accepts at least one version of the code execution tool.

The relevant check is the top-level `code_execution` capability in the model's `capabilities` object, which reports whether the running code can call the request's other tools. The two values can disagree. For Claude Haiku 4.5, `server_tools.code_execution.supported` is `true` while `code_execution.supported` is `false`, so the startup's loop needs a model whose `code_execution.supported` is `true`.